`condition` is the matcher in an Anthropic federation rule that accepts an expression written in Common Expression Language (CEL). Inside the expression, a token claim is addressed by placing `claims.` before its name:

```text
claims.google.compute_engine.project_id == "my-project"
```

For Google Kubernetes Engine (GKE) workloads federating to the Claude API, the useful inputs are the `google.compute_engine.*` claims (`project_id`, `zone` and `instance_name`) that a `format=full` identity token includes. Testing them in `condition` confines access to a specific cluster or node pool.